A board-game publisher answers follow-up rules questions in bulk, sending multi-turn threads to Claude Opus 5.5 through the Message Batches API. The team knows that one preprocessing step rewrites earlier turns, and wants affected items to fail visibly. Every item succeeds.

This is how batches treat the preserved-thinking check, which compares each replayed `thinking` block with the system prompt, tools and messages that came before it. A request field takes `drop_block` or `error`. While that field is unset, the Message Batches API never fails an item on this check and sends no diagnosis header. It drops the failing blocks or, on some models, can let them through.

To get failures, set the field to `"error"` explicitly on the batch requests. A batch that succeeds with the field unset says nothing about whether the history was edited.